`spend_limit_id` is the only path parameter of Get Spend Limit, a beta organization endpoint of the Claude API. It is a string, and it holds the ID of the spend limit to retrieve. The value replaces the placeholder at the end of the route:

```
GET /v1/organizations/spend_limits/{spend_limit_id}
```

The spend limit that it identifies is a configured cap on metered spend for one scope and period.